**What is Spacefast? I saw it while browsing plugins for Claude.**

Spacefast is a plugin listed in the Claude marketplace under the tagline "Build and share your AI work". Its listing says that it turns an idea into something you can share, and it names four kinds of output: a website, a dashboard, a report, or a small web tool. If you have been working out a project summary or a simple calculator with Claude, for example, Spacefast is presented as the way to make that work into a report or small tool that other people can open.